When a test fails, a user may want help finding out why and a proposal for how to fix it. The Claude marketplace listing for BrowserStack says its plugin provides both: debugging of failures and suggested fixes. That same listing adds test case management and the execution of manual as well as automated tests to what the BrowserStack plugin offers.